**While typing our event models I noticed that Claude's streamed `tool_use` block has an object for `input`, yet its deltas are strings. Should I merge each delta into that object?**

No, keep them apart. The Claude Messages API uses the two types on purpose, and they do different jobs. The `input: {}` in `content_block_start` reserves the block's slot in the content array and carries no arguments. The real value is built from the `partial_json` strings in the `input_json_delta` events, which are pieces of JSON text to concatenate. Model them as a string buffer next to the block, and turn the buffer into an object by parsing it at `content_block_stop`. For tools with `eager_input_streaming` set to `true`, the fragments aren't validated, so that parse can fail and needs a guard.